An anonymous request for a live transcript shows up as "(anonymous)" rather than a user ID in the log written by the Zoom plugin's captions example for the Windows Meeting SDK. The choice depends on a boolean, `bAnonymous`: when it is true the ID is withheld from the output, and otherwise `requester_id` is converted with `std::to_string` and printed. The host-side method that does this is `onRequestForLiveTranscriptReceived`.

```cpp
void ClosedCaptionControllerEventListener::onRequestForLiveTranscriptReceived(
    unsigned int requester_id,
    bool bAnonymous
)
```